**How to stream Claude progress updates to a status line**

Progress updates (beta) are notes that supported models such as Claude Sonnet 5.6 send as `thinking` blocks ahead of tool calls. To display them live on the Claude API, request thinking `display: "updates"` with the `thinking-display-updates-2026-08-18` beta and watch the event stream:

```sse
event: content_block_start
data: {"type":"content_block_start","index":1,"content_block":{"type":"thinking","thinking":"","signature":""}}

event: content_block_delta
data: {"type":"content_block_delta","index":1,"delta":{"type":"thinking_delta","thinking":"Tokens in auth.py last an hour. Checking whether session.py refreshes them."}}

event: content_block_delta
data: {"type":"content_block_delta","index":1,"delta":{"type":"signature_delta","signature":"Es8CCkYICxIM..."}}

event: content_block_stop
data: {"type":"content_block_stop","index":1}

event: content_block_start
data: {"type":"content_block_start","index":2,"content_block":{"type":"tool_use","id":"toolu_01A09q90qw90lq917835lq9","name":"read_file","input":{}}}
```

1. **Wait when a `thinking` block opens.** The start event above has empty text, so it isn't yet grounds for showing anything.
2. **Mark the block as an update at its first delta with text.** The words arrive in `thinking_delta` events, so append each one to the status line.
3. **Keep the signature.** A `signature_delta` follows the text. Each update has a signature of its own, separate from that of any reasoning block before it.
4. **Skip blocks that close without text.** An update may be empty whatever the `display` value, and an empty one gets no row in the interface.
5. **Expect the tool call next.** The update finishes streaming before the `tool_use` or `server_tool_use` block opens.
6. **Don't wait for an update on every call.** A call has either one or none, since the model can omit any of them.

Several seconds of silence before an update is normal, so a gap of that size shouldn't be reported as a stalled stream.